**Do I have to fetch a base branch myself before handing it to `/code-review ultra` in Claude Code?**

No. When the base branch you pass isn't in your clone, Claude Code fetches it from origin before comparing. If the review is still refused because no merge-base (shared commit) exists, the hint says:

```text
<branch> was fetched from origin but shares no history with HEAD. If another branch is your real base, pass it explicitly (`/code-review ultra <branch>`)
```

A different hint appears when Claude Code can't tell whether your clone is shallow: it suggests `git fetch --unshallow origin` instead. This distinction applies from v2.1.221; earlier versions suggested the unshallow command for every fetched base branch.